An intern at a logistics firm is writing code that looks up the stored parcel list for an email agent. He wraps the lookup in a try/catch, expecting an exception when nothing has been saved yet, and then reads `.packages` straight off the result.

He needs a null check. The UI State and Components Specification, a design document in the email-agent demo of anthropics/claude-agent-sdk-demos, defines the TypeScript read operation as `uiState.get<T>(stateId: string): Promise<T | null>`. It fetches a UI state (persistent, structured data) by its unique ID, and the result is null if that state doesn't exist. The generic `T` is the state's type.

```typescript
interface PackageState {
  packages: Array<{ id: string }>;
}

const state = await uiState.get<PackageState>("package_tracker");
if (state === null) {
  // no state exists under this ID
}
```